**The customer-facing quote in quote-build**

The customer-facing quote is one of the documents produced by the `quote-build` skill in Anthropic's Claude for Manufacturing plugin. It contains line items, prices, quantity breaks, lead time, validity period, terms, and the assumptions and exclusions list. The terms cover payment, freight, packaging and liability, as the customer stated them, or the plant's standard where one was never stated. A quote is a controlled document, so it uses the plant's own template captured during `onboarding` and never the plugin's house style.